# Adaptive reasoning and extended thinking in Claude Code

Extended thinking is the reasoning Claude emits before it responds. Adaptive reasoning makes that thinking optional on each step: routine prompts can get a faster reply, and deeper thinking is reserved for steps that gain from it. On a model with adaptive reasoning, the effort level is the primary control over the amount of thinking.

Fable models, Sonnet 5 and later, Haiku 5.5, and Opus 4.7 and later always reason adaptively. The fixed thinking budget mode doesn't apply to them, and neither does `CLAUDE_CODE_DISABLE_ADAPTIVE_THINKING`. Opus 4.6 and Sonnet 4.6 can return to the earlier scheme: setting `CLAUDE_CODE_DISABLE_ADAPTIVE_THINKING=1` restores a fixed budget governed by `MAX_THINKING_TOKENS`.

Three controls switch thinking on or off:

* **Current session:** `Option+T` on macOS, or `Alt+T` on Windows and Linux.
* **Global default:** the thinking mode toggle in `/config`, stored as `alwaysThinkingEnabled` in `~/.claude/settings.json`.
* **Environment:** `MAX_THINKING_TOKENS=0` disables thinking.

None of them can turn thinking off on Opus 5.5 and later, Sonnet 5.5 and later, Haiku 5.5, or the Fable models. On those models you adjust the effort level to change how much they think.

Display is a separate matter from generation. Claude Code collapses thinking output by default, and `Ctrl+O` toggles verbose mode, where the reasoning appears as gray italic text. Interactive sessions on the Anthropic API receive redacted thinking blocks by default, so the full summaries are available on expansion only with `showThinkingSummaries: true` in settings. Billing covers every thinking token generated, including those that stay collapsed or arrive redacted.